A university IT coordinator is writing a short internal guide for colleagues who manage the department's Claude setup. One question keeps coming up: if someone needs to point monitoring data at a new place, what are the allowed routes?

According to Anthropic's Claude changelog of December 16, 2026, there are three ways to add, change or delete a telemetry destination, meaning a place where telemetry data is sent. The first is OpenTelemetry settings in the Console. The second is signing in to the ant CLI, a command-line tool, as an admin:

```
ant auth login --admin --profile otel-setup
```

The third is a service account's `org:admin` token. Her guide should leave API keys off this list, because they, Admin API keys included, can only view and test destinations.